A product manager at a small software company has been working with Claude on next quarter's priorities. What she lacks is the customer's side of the story, which sits in Intercom. She wonders whether Claude can reach that material at all.

The Claude marketplace on claude.com lists an Intercom connector for this purpose. Its one-line description reads "Access to Intercom data for better customer insights," which matches her need: she wants a clearer picture of customers, drawn from data that lives in Intercom.

To get it, she opens the listing at claude.com/marketplace/plugins/intercom-connector and selects "Add to Claude," which opens in a new tab. The connector is the Intercom MCP Server, and its listing says it gives AI tools access to conversations, tickets and user data.